**Q: I just installed claude-for-legal and thought I'd skip the interview and build my regulatory profile with customize instead. That works, right?**

It doesn't. The customize skill in the regulatory-legal plugin adjusts a profile that already exists. Its first instruction to Claude is to read two files: the plugin config at `~/.claude/plugins/config/claude-for-legal/regulatory-legal/CLAUDE.md`, and the shared company file one level up at `~/.claude/plugins/config/claude-for-legal/company-profile.md`.

If the plugin config is missing, or still contains `[PLACEHOLDER]` values, Claude is told to send you to setup first, with this message:

> You haven't run setup yet. Run `/regulatory-legal:cold-start-interview` first — customize is for adjusting a profile you already have.

Once the cold-start interview has filled in the profile, `/regulatory-legal:customize` is available for individual changes.